**Replying "started, check back later" from a build server**

A firmware engineer has a compile tool that Claude Code calls through a Model Context Protocol (MCP) server. He wants to tell Claude Code that the build has begun and the output will come later.

The MCP tasks extension covers this. When the `tools/call` request carries the `io.modelcontextprotocol/tasks` extension, the server returns a task object as the JSON-RPC `result` of its response:

```json
{
  "resultType": "task",
  "taskId": "build-7f3a9c2e",
  "status": "working",
  "statusMessage": "Compiling, 40 of 212 files done",
  "createdAt": "2026-10-22T14:03:07Z",
  "lastUpdatedAt": "2026-10-22T14:03:07Z",
  "ttlMs": null,
  "pollIntervalMs": 10000
}
```

No `content` array is needed. The field that marks the reply as a task is `resultType`, set to `"task"`. If he leaves it out, Claude Code reads the reply as a plain result. `statusMessage` and `pollIntervalMs` are optional.